Six business operations workflows can be started on demand by typing a slash command: evaluating a vendor (`/vendor-review`), documenting a process (`/process-doc`), creating a change management request (`/change-request`), planning resource capacity (`/capacity-plan`), generating a report for leadership (`/status-report`) and creating or updating a runbook (`/runbook`). Each is an explicit workflow that the user invokes. Together they make up the command set of Anthropic's Operations plugin in anthropics/knowledge-work-plugins.